**We're a big team. Can someone make one design system the official one in Claude Design and stop people from changing it?**

Yes, through an admin role that Anthropic introduced for larger teams in the Claude Design update of June 17, 2026. The role has two stated powers: it can approve a single standard design system, and it can lock down edits. This fits with the main change in that update, which is that Claude Design keeps to your design system across projects. If your organization is on Enterprise, note that as of that date Claude Design was in beta and off by default there until an admin turns it on.